**`CLAUDE_CODE_USE_BEDROCK`**

`CLAUDE_CODE_USE_BEDROCK` is the environment variable that enables Amazon Bedrock in Claude Code when set to `1`.

Bash or Zsh:

```bash
export CLAUDE_CODE_USE_BEDROCK=1
export AWS_REGION=us-east-1  # optional if your AWS profile already sets a region
```

PowerShell:

```powershell
$env:CLAUDE_CODE_USE_BEDROCK = "1"
$env:AWS_REGION = "us-east-1"  # optional if your AWS profile already sets a region
```

The second line in each example is not always required. Set `AWS_REGION` only if you want to override the region in your AWS profile, or if that profile has no region at all.